# How to log spend by team or project on a Claude apps gateway

A Claude apps gateway can record a group name next to the tokens and cost of each request, so you can see what a team or project spends. You choose a group that your identity provider (IdP) sends for its members and set it in their Claude Code settings. Caps, pooled budgets, and routing aren't affected. Every gateway replica and every developer machine needs Claude Code v2.1.327 or later.

**1. Add a label to `gateway.yaml` and redeploy.**

```yaml
admin:
  billing_group_tag: team
```

The short label stays between Claude Code and the gateway. If the file had no `admin:` block before, the redeploy also turns on spend tracking, and developers see their spend in `/usage`.

**2. Refresh sign-ins.** Developers run `/login` to pick up the change. Otherwise, wait up to `session.ttl_hours` for their sign-ins to renew.

**3. Name the group.** Set `attributionProject` at any settings level, spelled as the IdP sends it, letter case included. When Microsoft Entra ID sends group Object IDs, use the Object ID. This `.claude/settings.json` in a repository applies once the developer trusts the folder:

```json
{
  "attributionProject": "payments"
}
```

**4. Add up the cost.** The gateway's audit log has a `spend.metered` event for each request that counts toward spend:

```json
{"ts":"2026-11-12T12:42:56.799Z","evt":"spend.metered","request_id":"d4be8cb3-143f-430c-9898-bbe6c7129127","sub":"robin-0001","billing_group":"payments","model":"claude-opus-4-7","input_tokens":100000,"output_tokens":20000,"cache_read_input_tokens":0,"cache_creation_input_tokens":0,"cents":100}
```

Sum `cents`, the gateway's cost estimate in US cents, per `billing_group` value. The gateway doesn't store these events, so retain them in your log pipeline.